`GET /v1/compliance/apps/sessions/local/{session_id}` retrieves the metadata of a single local session, meaning one that ran on a Claude Enterprise user's machine. It has two siblings in the Compliance API:

```
GET /v1/compliance/apps/sessions/local                        # lists session metadata
GET /v1/compliance/apps/sessions/local/{session_id}           # one session's metadata
GET /v1/compliance/apps/sessions/local/{session_id}/messages  # one session's transcript
```

Each of the three needs the `read:compliance_user_data` scope. Their calls count only against the shared Compliance API rate limit; the second request budget that applies to the remote session endpoints does not cover them.